**Q: If I hit a bug in self-hosted Claude Managed Agents, can Anthropic support just pull the server log from their side?**

They can't. Anthropic has no remote access to your server or to its log. It also has nothing to authenticate with: of the credentials that the server accepts, Anthropic issues none and holds none. The log goes to standard error, and Docker, Kubernetes, or your service manager collects it from there. Inbound connections to the server come from your own applications and from workers, the programs that run the agent's shell and file tools in sandboxes. That direction is fixed for workers: they connect to the server, and the server never connects to them.